Checking a Zoom webhook integration can follow a fixed sequence. First confirm that the endpoint is reachable, then that signatures verify, then that URL validation is handled, then that event subscriptions are set up, and then that the processing pattern is right. After those five come quick probes, a fast decision tree and a guardrail for retries and idempotency. This is the order of the Webhooks 5-Minute Preflight Runbook, part of the partner-built Zoom plugin in Anthropic's knowledge-work-plugins repository.